A freelancer building a demo for a bike shop runs the store's tool server on his own machine and opens a tunnel so that the agent hosted by Anthropic can reach it. Every request comes back with HTTP status 421.

The 421 comes from the DNS-rebinding check in storefront-mcp-server, the MCP server in the anthropics/commerce-agents repository that a hosted shopping agent on Managed Agents calls. During development the server should be reached through an HTTPS tunnel that does two things: it terminates on loopback, the local address where the server listens, and it rewrites the `Host` header to `127.0.0.1:<port>`. Otherwise the check answers 421.

His fix is in the tunnel's configuration. With the server on its default address of `127.0.0.1:8200/mcp`, the tunnel must forward to that address and send `127.0.0.1:8200` as the `Host` header.